**Decision guide: filter by a project tag or group by it**

The Usage and Cost Analytics API on Claude Platform offers two ways to get the usage or cost for one value of a project tag, which is a key and value pair such as `cost_code` and `CC-4410`. Both belong to the beta under the header `analytics-usage-cost-2026-08-24`.

**Filter when grouping limits get in the way.** A request that only filters by project or project tag, for example with `tags[claude_project][cost_code][]=CC-4410`, falls outside the limits on grouping by project or project tag. The trade-off is that the key and the value both travel in the URL, so both can show up in request logs. Spell the value exactly, since values in a report request are case-sensitive. Keys are not.

**Group when the value should stay out of the URL.** Send `group_by[]=tags.claude_project[cost_code]` and pick out the rows for the value you want. The key `cost_code` is still in the URL. The request must now fit the grouping limits or it returns a `400` error. With no other dimension, such as `model`, in `group_by[]`, the limits depend on `time_bucket_width`:

| `time_bucket_width` | Longest range | Project tags you can group by |
| --- | --- | --- |
| `1d` or not set | 31 days | Up to 5 |
| `1h` | 3 days | Up to 1 |
| `1m` | 6 hours | Up to 1 |

**Read rows with the stored key.** A row displays the tag key as it is stored, and that spelling may differ from the one in your request. Code that selects rows after grouping has to look up the value by the stored spelling. You can list the stored keys with an Enterprise Admin API key that has the `read:project_tags` scope.